**`effort.level` when the level is unsupported or just changed**

`effort.level` in the JSON input of a Claude Code hook normally reflects the effort level setting when the hook runs. Hooks are handlers that Claude Code runs automatically at lifecycle events, and the `effort` object is present for events with a tool-use context, on models with effort. Two cases need care. If the model doesn't support the level you chose, `level` is the level that actually ran. And a level you changed can show in this field before it starts.

```json
{ "effort": { "level": "medium" } }
```